**Tracing a Claude Enterprise plugin back to the key that created it**

To confirm that a publishing pipeline created a plugin, look for its key ID in the Plugins API response, shaped `{"type": "api_actor", "api_key_id": "apikey_..."}`. Someone working in claude.ai shows up as `{"type": "user_actor", "user_id": "user_...", "email_address": "..."}`, possibly with a `null` email. The trail can end early: Git-synchronized plugins, and any others with no recorded creator, give `null`. Additional actor types are possible as well. This information lives in the plugin's `created_by` field.